Five paid plans, Claude Pro, Max, Ultra, Team, and Enterprise, include beta access to Anthropic's tool for making visual work with Claude. Subscribers can use it from the Artifacts tab, from Claude Code, or within any other Claude conversation, and anyone already working at claude.ai/design sees no change. The tool is Claude Design, and these availability details come from an article dated July 24, 2026 by Nate Parrott, a product designer at Anthropic.